# Decision Guide: Warehouse and Product Analytics Tools for the Data Analyst Plugin

Anthropic's Data Analyst plugin, in the anthropics/knowledge-work-plugins repository, refers to connected tools through placeholders. Its files use `~~category` to mean whichever tool you connect in that category, so `~~data warehouse` could be Snowflake, BigQuery, or any other warehouse that has an MCP server, which is how a tool is connected. This guide covers two of the categories, using the lists in the plugin's `CONNECTORS.md`.

**If your warehouse is BigQuery.** BigQuery is one of four included servers for `~~data warehouse`, and it is the only one of the four that is not marked as a placeholder entry.

**If your warehouse is Snowflake, Databricks or Definite.** These three are also included servers, but each carries an asterisk in `CONNECTORS.md` with the note "Placeholder — MCP URL not yet configured". Their entries exist without a configured URL.

**If you use Redshift, PostgreSQL or MySQL.** None of them is among the included servers. All three are listed as other options for the data warehouse category.

**If you have no warehouse connection.** The plugin's README says that you can paste SQL results or upload CSV/Excel files for analysis and visualization. Claude can also write SQL queries for you to run manually and then analyze the results that you provide.

**If your product analytics tool is Amplitude.** The plugin includes an Amplitude server for the `~~product analytics` category, with no asterisk on its entry.

**If you use Mixpanel or Heap.** Both are named as other options for product analytics. Once one of them is the tool you connect in that category, `~~product analytics` stands for it.